Calling the Activity Feed with a Console Admin API key takes one edit to the cURL examples for Claude's Compliance API. They expect a Compliance Access Key in `$ANTHROPIC_COMPLIANCE_ACCESS_KEY`. Reusing that variable for the admin key would replace any Compliance Access Key already stored in it, so set a separate one:

```bash
export ANTHROPIC_ADMIN_KEY=sk-ant-admin01-...
```

Then change the variable in the Activity Feed request to `$ANTHROPIC_ADMIN_KEY`.